**Am I right that the variance-analysis skill in Anthropic's finance plugin gives no fixed dollar cutoff for investigating a variance, and ties it to company size instead?**

Correct. The skill's recommended framework lists the dollar materiality threshold as "Organization-specific" for all four comparison types, which are actual vs budget, actual vs prior period, actual vs forecast and sequential month-over-month. It says to set the dollar amount based on the organization's size. As a reference point, it describes 0.5%-1% of revenue as common practice for income statement items. The dollar threshold works alongside a percentage threshold, and exceeding either one triggers investigation. The skill does not provide financial advice, and it says qualified financial professionals should review analyses before reporting.